For a conversation to pick up from the summary that the Claude Messages API wrote, the summary has to be in the history sent next time. Under threshold compaction (beta) it arrives in a `compaction` block inside the response, so the history should receive the entire response content, that block included. A Python SDK client does this with one line after each call:

```python
messages.append({"role": "assistant", "content": response.content})
```